**My Docker host has a long list of volumes. Which ones hold session files for self-hosted Claude Managed Agents, and how do I tell how old they are?**

In a Docker Compose deployment, each session's `/workspace` volume is named `<project>-ws-<session-id>`, so the name tells you both the project and the session. A label filter lists the sessions' volumes:

```bash
docker volume ls --filter label=cma-server.workspace=true
```

For a volume's creation time, inspect it by name:

```bash
docker volume inspect <name>
```

Dates are useful when you restore a database backup, because sessions created since the backup lose their `/workspace` files unless you copy them out first.